Asked to run a test script and rewrite a config file, an agent in Claude Managed Agents carries out both actions in an isolated compute instance. The loop that issues those tool calls is somewhere else, on Anthropic's orchestration layer, and it reaches the instance through the calls. The instance that handles bash, file operations and code, and that does not host the agent loop, is known as the container.